**Q: I run Claude Code in auto mode most of the day. Anything to watch for when picking fallback models?**

Yes: put at least one model in the chain that auto mode supports. A fallback model chain, set with the `--fallback-model` flag or the `fallbackModel` setting, lists the models that Claude Code tries in order when the primary model is overloaded or unavailable. While you're in auto mode, Claude Code skips any entry that auto mode doesn't support.

The same skipping happens in plan mode while the classifier reviews commands, so the advice also holds if you use that mode. A chain made up only of unsupported models leaves Claude Code with no entry to try in those situations.